The `workspace_rate_limit` entry returned by a workspace update in Claude's Rate Limits API (Admin API) matches the shape of one item in the workspace list endpoint's `data`. Its `limits` array holds just the overrides left on that group once the change is made. A limiter type that was cleared is missing from it, and the array is empty if the workspace has no override remaining there. The entry already includes the request's changes, even if a list call right afterward doesn't. Updates aren't available on Claude Platform on AWS.